Which Claude usage has nobody assigned to a season yet? A community theater's developer wants that list so that staff can finish their labeling. His first attempt returned everything the organization had used.

In the Usage and Cost Analytics API, an empty entry in a project tag filter selects usage that has no value for the tag:

```
tags[claude_project][season][]=
```

With the SDK or the `ant` CLI, the value is an empty string, as in `{"claude_project": {"season": [""]}}`.

The developer had typed `seasons`, a key that the theater never created. On such a key, an empty entry matches all usage, and a value such as `Spring` matches nothing. Correcting the key to `season` fixed the list. The key is part of the URL and can appear in request logs. Project tag filtering is in beta under the header `analytics-usage-cost-2026-08-24`.